**We have a pile of independent prompts for Claude and want to submit them together from Python. What does the payload look like?**

Use batch processing, which the Anthropic Python SDK places under `client.messages.batches`. The `create` method takes `requests`, an array in which every item has two keys. `custom_id` is an identifier for that request, and `params` holds the same parameters as a standard Messages API call:

```python
from anthropic import Anthropic

client = Anthropic()

client.messages.batches.create(
    requests=[
        {
            "custom_id": "my-first-request",
            "params": {
                "model": "claude-opus-5-6",
                "max_tokens": 1024,
                "messages": [{"role": "user", "content": "Hello, world"}],
            },
        },
        {
            "custom_id": "my-second-request",
            "params": {
                "model": "claude-opus-5-6",
                "max_tokens": 1024,
                "messages": [{"role": "user", "content": "Hi again, friend"}],
            },
        },
    ]
)
```

Each item carries its own `model`, `max_tokens` and `messages` inside `params`.